**Q: Dynamic filtering on Azure-hosted Microsoft Foundry: yes or no?**

No. Microsoft Foundry (hosted on Azure) offers only `web_search_20250305`, the basic version of Claude's web search tool. The same limit applies to Claude Models on Google Cloud (Google managed).

Dynamic filtering means that Claude writes and runs code to filter search results before they reach the context window, keeping only the relevant information. It comes with `web_search_20260209` and later versions and works with Claude 4.6 and later models and Claude Mythos Preview. Since those two platforms don't offer the later tool versions, choosing a newer model there won't give you the feature. Ordinary web search with citations still works on both through the Messages API.